**Q: Is there an auto-refresh for `ANTHROPIC_AUTH_TOKEN`? How do I know when my Claude Console `org:admin` token has run out?**

There's none. The token is short-lived, and nothing renews the value stored in that variable. Your cue is requests that begin returning 401. Recover in two stages.

First, run the export again. It gets a new token if the old one has expired:

```bash
export ANTHROPIC_AUTH_TOKEN=$(ant auth print-credentials \
  --profile admin --access-token)
```

Second, if 401 responses persist, sign in again with the `ant` CLI and then repeat the export. Use the same login command as the first time. That is `ant auth login --profile admin --admin` in the standard flow, or the version with `--scope "org:admin"` if that's how you signed in originally.